`otlpDesktopLogLevel` ("Desktop telemetry export level", since 1.9255.0) is a managed-configuration key in Claude Desktop on 3P (third-party deployments). It sets the lowest level of the Claude Desktop application's own events to export to your OpenTelemetry collector, separate from tasks and Code sessions. The values are `off`, `error`, `warn`, `info` and `debug`, and the default when unset is `error`. Choosing `off` also means users cannot rate Claude's responses.